Before restricting outbound traffic on his Claude Code fleet, release engineer Arjun assumed that every component would reach the outside world through the same proxy. His fleet includes an orchestrator, custom hook scripts and git pushes under the team's own credentials.

With the self-hosted Agent Proxy (public beta), some traffic skips the proxy. The runner egress rule lets the runner's user reach only the proxy's address and port, so Arjun has to plan for that traffic from four sources:

* the orchestrator
* its `spawn-runner` hook, which starts runners
* lifecycle hooks
* pushes that the runner makes with his team's own git credentials

A related case involves cloning. On a runner without Anthropic-managed git, a `checkout` hook's own clone skips the proxy, so the egress rule blocks it.